# Decision guide: should this tool be strict?

Strict tool use, switched on in the Claude API with `strict: true` on a tool definition, holds Claude's tool arguments to the tool's JSON Schema. Four questions settle whether to use it for a given tool.

**Does your need match what it is for?** Choose it when you have to:

- validate tool parameters,
- build agentic workflows,
- ensure type-safe function calls, or
- handle complex tools with nested properties.

**Is the entry one of the two toolsets that refuse it?** The computer use toolset entry, `computer_toolset_20260801`, and the browser use toolset entry, `browser_toolset_20260801`, do not accept `strict: true`. Setting it on either one gets the request rejected, so leave the flag off those entries.

**Can the schema be written in the supported subset?** A strict tool's `input_schema` is standard JSON Schema with some limitations. Only part of JSON Schema is available, so check an existing schema against those limits before marking its tool strict.

**Is your platform covered?** The feature is stable on each of these:

| Platform | Status |
|---|---|
| Claude API | stable |
| Amazon Bedrock | stable |
| Amazon Bedrock (bedrock-runtime) | stable |
| Claude Platform on AWS | stable |
| Claude Models on Google Cloud (Anthropic managed) | stable |
| Claude Models on Google Cloud (Google managed) | stable |
| Microsoft Foundry | stable |

As an example, a team running an agent on Microsoft Foundry with `claude-opus-5-6` and a custom tool whose arguments have nested properties has a listed use case, a supported model and a stable platform. Its remaining check is whether the tool's schema fits the supported subset.